**The `source` picker in Claude Code's diff dialog**

The `source` picker sits above the file list in the diff dialog, the block that `/diff` opens in Claude Code's classic renderer. It appears only after Claude has edited files. The picker offers one turn view for each of your prompts that led Claude to edit files, labeled `T1`, `T2`, and so on. Selecting a turn view limits the dialog to the edits from that turn, and selecting `Current` returns to the working tree. Turn views come from Claude's file edits rather than from git, so a change made through a shell command shows only under `Current`.